Nothing in a concert-ticketing assistant's code changed overnight, yet open chats on Claude Sonnet 5.6 now return 400 errors on the Claude API. The assistant reaches the venue's system through the MCP connector, and the venue has just added a tool to its server.

The prefix check, which tests whether content before a thinking block still matches what Claude saw, normally compares what you sent. There are two exceptions where it compares what the API fetched: a file sent by URL and, on the Claude API, an MCP tool list. An identical request can therefore fail when the remote content differs, and Claude Sonnet 5.6 returns a 400 by default.

With the MCP connector, append-only code must also pin each server's tool list. The venue's seating map, sent by URL, likewise needs the same content at that address throughout a conversation.